The hybrid approach in the Windows Video SDK guide of the partner-built Zoom plugin (Anthropic's knowledge-work-plugins repository) uses the Zoom Video SDK's Canvas API and Raw Data Pipe simultaneously. The Canvas API, where the SDK renders to a window, handles display. The Raw Data Pipe, which delivers frames to a delegate, handles processing. The guide's tip is to use a lower resolution for processing to reduce CPU load.

```cpp
// Use Canvas for display
user->GetVideoCanvas()->subscribeWithView(displayHwnd, aspect, resolution);

// Use Raw Data for processing (different delegate)
user->GetVideoPipe()->subscribe(ZoomVideoSDKResolution_360P, processingDelegate);
```